In rfq-to-quote, the Claude for Manufacturing skill that carries a customer's request for quote through to a priced quote, a counter on price leaves the design alone. Step 7, which builds the internal estimating model, is not re-run, and CAD is never reopened, because nothing about the part has changed. The member skill `quote-build` re-derives the price from the stored operation record instead. The revised quote still passes through Gate 4, where the estimator reviews and releases it, exactly as any other quote would.